Prompt caching on the Claude API saves time in step with how much of the prompt is cached. On a long prompt the saving can be large. On a short one it can be too small to measure, even where the cost saving is large. If the measured seconds don't move, caching is not a latency lever for that workload, and whether to keep it is a question of cost.